**A cached MCP skill stays an MCP skill**

After a host restarts, a skill file it saved from an MCP server still has to be recognized as having come over MCP, and it must not turn up when the host scans for skills on the filesystem. A cached `SKILL.md` is therefore stored somewhere that local skill discovery does not search. The MCP Skills extension makes both points mandatory for hosts: exclusion from filesystem-skill discovery paths and preservation of MCP origin.